**How to save a person found in Prospector with the Common Room contact-research skill**

The contact-research skill belongs to the partner-built Common Room plugin in anthropics/knowledge-work-plugins. When someone is missing from the user's Common Room workspace, the skill has Claude look them up in Prospector, Common Room's business contact data, by name and company. These steps take a Prospector match through to a saved contact.

1. **Present the short output.** Claude is told to use this template, filling in only the fields that Prospector returned:

```
## [Name] — Prospector (not in your workspace)

**Person:** [role, company — only fields returned]
**Company:** [employees, sub-industry, technologies, location — only fields returned]

**Next step:** "Want me to save [Name] as a contact in Common Room?"
```

2. **Ask before writing.** The skill requires a question to the user ahead of every write, with the fields and their values shown.

3. **Use only real details.** Contact details are never to be invented.

4. **Create the contact once the user agrees.** The tool is `commonroom_create_object`, and the skill says to pass it `prospectorContactId`.

5. **Report the outcome.** Claude is to state what was saved and to name anything that was rejected, together with the reason.

One property of Common Room affects step 4. According to the skill, contacts upsert, meaning that a save can either create or update a record. Saving a contact that already exists updates that contact.